**Q: I remember that everyone using Code in Claude Desktop on Windows had to have Git installed. Still true?**

Only for older versions. Claude Desktop versions earlier than 2.9939.2 need Git for Windows for every Code session. From 2.9939.2 on, it is needed by Code sessions that use a Git worktree and by hooks written for Bash. If your Claude for Government fleet runs a version earlier than 2.9939.2, you have two choices. Install Git on the devices whose users will work in Code, or turn **Code in Claude Desktop** off under Product availability, so that users are not prompted to install Git.